**Q: My Bluetooth app on the Cardputer-Adv throws OSError(-519) whenever it tries to advertise, no matter how I shape the payload, and my iPhone can't see the device. Any idea?**

The payload isn't the cause. According to the m5-onboard skill in Anthropic's cwc-makers plugin, UIFlow's default NVS setting `boot_option=1` starts a background Flow-pairing BLE advertise that wedges the NimBLE controller on the Cardputer-Adv (ESP32-S3). Later `gap_advertise(adv_data=...)` calls from user code hit OSError(-519) "Memory Capacity Exceeded" regardless of payload shape. The device ends up advertising with empty AD fields, which iOS and the desktop Claude Buddy app filter out.

BLE peripherals on this board require NVS `boot_option=2` plus a custom `main.py`. The skill's `install_apps.py` sets `boot_option=2` automatically when the bundle ships a root `main.py`.